A freelance developer, Tomás, wrote an inventory script for one client and wants to sell it to two more. The script lists the Claude add-ons that an organization has created. His first client is on Claude Enterprise. The second has only a Claude Console organization for its API work, and the third has HIPAA readiness enabled.

His script calls `GET /v1/organizations/plugins`, the List Plugins endpoint, which is part of the Plugins API in the Claude API. The Plugins API is available to Claude Enterprise organizations only. It is not available to Claude Platform (Claude Console) organizations, which rules out the second client. It is also not available to organizations with HIPAA readiness enabled, which rules out the third. Before offering the script again, Tomás should ask each prospect two questions: whether the organization is on Claude Enterprise, and whether HIPAA readiness is turned on.